A ticket lands on the platform team at a news-summarizing service: "How long do traces of our Claude calls stick around, and who can read them?" The team sends those traces to its monitoring vendor and first assumes Anthropic sets the answer.

With OpenTelemetry export for the Claude Messages API (`/v1/messages`), SDK spans go directly from the team's environment to its exporter. After delivery, the data is held by the chosen service, outside Anthropic, under that service's retention and access controls. The ticket is answered from the monitoring vendor's settings.

On Anthropic's side, spans have the same zero data retention (ZDR) eligibility as the feature that produces them. OpenTelemetry export is not HIPAA eligible, although HIPAA organizations can export metadata.